The user message's `content` list in a URL-based PDF request to Claude holds two blocks: a `document` block with a `url` source, then a `text` block with the question. The Anthropic Python SDK sends it through `client.messages.create` together with `model` and `max_tokens`. The response's `content` returns the answer as text blocks, and `usage` lists `input_tokens` and `output_tokens`.

```python
client = anthropic.Anthropic()
message = client.messages.create(
    model="claude-opus-5-6",
    max_tokens=1024,
    messages=[
        {
            "role": "user",
            "content": [
                {
                    "type": "document",
                    "source": {
                        "type": "url",
                        "url": "https://assets.anthropic.com/m/1cd9d098ac3e6467/original/Claude-3-Model-Card-October-Addendum.pdf",
                    },
                },
                {"type": "text", "text": "Summarize the tables in this PDF."},
            ],
        }
    ],
)

print(message.content)
```